**Pre-send checklist for a Claude API latency search report**

Run through these items before handing over the report of a measured search, in which many latency changes to a Claude API workload were compared on an eval.

- [ ] **The outline is the standard one, plus two.** The usual latency-optimization report skeleton is intact, and two sections have been added: "the rules written beforehand" and "combinations by configurations".
- [ ] **No configuration is missing from the results.** A configuration is one particular mix of model, effort and thinking. All of them appear under the results, not only the winners. A plot or a table is acceptable.
- [ ] **Early eliminations can be traced.** A combination is a set of changes switched on together. "Combinations by configurations" shows what the first pass dropped, gives the number behind each drop, and says what was left out.
- [ ] **Result cells are ratios.** In the options table, which has one row per lever (candidate change), each Result compares the lever with the baseline, the current setup, that ran in the same pass. The interval is present, then quality, then cost per task.
- [ ] **Nothing says "not tried" without saying why.** Where the cause lies in the workload or the lever itself, the reason is one such as "doesn't apply here", "not available", "already in the baseline" or "small expected gain".
- [ ] **Each "not available" was confirmed.** It was checked on the lever's fetched documentation page rather than on a cached availability list alone, because the eval never gets to correct a skip.